A grace period of up to 24 hours applies when Anthropic can't write Sealed Safety Data to your bucket under Enterprise Frontier Safeguards (EFS, in beta). Sealed Safety Data means prompts, responses, and model reasoning encrypted in Anthropic's format. While the grace period runs, requests to the affected workspace keep working. Once it's over, Anthropic might refuse them. Amazon S3 and Google Cloud Storage buckets get the same maximum length.